**Someone said our login page has to "be the OAuth server" if our desktop app opens it for Sign in with Claude. Meaning what, in practice?**

An app waiting on Sign in with Claude (beta) can open your login page, provided the page acts as RFC 8252 describes:

1. The app sends its own `state` and code challenge.
2. Your page passes the app only a single-use code, and only by redirecting to a registered URI that the app receives on the device. Match that URI exactly, apart from a local URI's port.
3. The app checks `state` on return and redeems the code with its verifier.

If an HTTPS URI opens in a browser instead of the app, have its server discard the code and redirect to an error page.